When a pilot with one school district ends, a homework-feedback startup wants to pull its grading bot out of the pilot's Claude workspace while leaving the bot itself in place. The developer needs the exact HTTP routes.

The bot is a Workload Identity Federation (WIF) service account, a non-human identity on Claude Platform, and the Admin API treats its workspace memberships as a subresource. The routes for the account and its explicit memberships are:

```text
GET    /v1/organizations/service_accounts/{service_account_id}
POST   /v1/organizations/service_accounts/{service_account_id}
GET    /v1/organizations/service_accounts/{service_account_id}/workspaces
POST   /v1/organizations/service_accounts/{service_account_id}/workspaces
DELETE /v1/organizations/service_accounts/{service_account_id}/workspaces/{workspace_id}
```

The first two read and update the account itself. The last one is what the developer needs, and unlike `GET` and `POST` on memberships, it carries the workspace ID in the path. Each request takes the API version header and an `org:admin` OAuth token. Membership in the organization's default workspace is implicit for every service account.